The `/one-pager` command of the Investment Banking plugin in Anthropic's anthropics/financial-services repository runs through five steps to make a one-page company strip profile. Step 1 gathers company information. Step 2 checks for available PowerPoint (PPT) template skills. Step 3 loads the `strip-profile` skill to create the profile. Step 4 is a visual review of the slide, and Step 5 delivers the output to the user.